The **Share** button on a Claude plugin both grants and revokes access. On a Team or Enterprise plan, someone who created or uploaded a plugin and shared it with members of their organization can withdraw it from one of them by selecting **Share** on that plugin again and removing the person from the list of people with access. After the removal, the plugin no longer loads for that person. **Share** sits at the top of the plugin's page in claude.ai and the Claude desktop app.